"I set it to automatic, so why is it asking me something?" writes the developer of a stock-footage library, whose Claude agent retags video files at four in the morning. His proposed fix is a loop that says yes to anything pending.

In Claude Managed Agents (beta `managed-agents-2026-04-01`), the `auto` permission policy does not promise an uninterrupted run. It is set on the agent's toolset like this:

```json
"default_config": { "permission_policy": { "type": "auto" } }
```

Under `auto`, a tool call can pause for approval, and the answer is `allow` or `deny`. Which one fits depends on whether a person is present. For a run that nobody is watching, such as the 4 a.m. retagging job, the paused call is answered with `deny`. The yes-to-everything loop should not be written: answering `allow` to every paused call is never the right handling.